**We're adding async tools to an agent that already summarizes its history on demand. Any conflict to design around?**

There is one. With async tools on the Claude API, a `tool_result` block can have `status: "running"`. If a request sets `compaction` (the on-demand compaction beta, header `compact-2026-09-04`) and its `messages` contain such a block, the request returns a 400 error.

The check depends on what is in `messages`, and not on the tool's actual state. Waiting for the tool to finish doesn't clear it: the error applies for as long as the `running` block stays in the history you send. Before your agent asks for a summary, have it check whether any `tool_result` with `status: "running"` is still in `messages`.